An agent team on Claude Opus 5.5, meaning a lead that can start same-model helpers through a tool, was already fast on the DRACO deep research benchmark in Anthropic's Claude API runs at `medium` effort. With no time prompting, it took about half a single agent's time on the typical task and scored 3.3 points lower. Adding a sentence that time matters and an elapsed-time clock cut the team's typical time by 17% and cost by 20%, and lowered its score by 1.6 points.